**Q: We're building partner tooling on Zoom. How do I set up a new customer through the Commerce API and then attach people to that account?**

Two POST operations in the Account Management tag of the Zoom Commerce API cover this, as listed in the Commerce reference of the partner-built Zoom plugin in anthropics/knowledge-work-plugins:

```
POST /commerce/account
POST /commerce/account/{accountKey}/contacts
```

The first, operation ID `createAccount`, creates an end customer account. The second, operation ID `addAccountContact`, adds contacts to an existing end customer account or to your own account, identified by `accountKey` in the path. Both paths use the singular `account`, and both are relative to the base URL `https://api.zoom.us/v2`.